"Give gravity readings to three decimals" is a house rule in a craft brewery's batch assistant, built on `claude-opus-5-5`. The rule arrived mid-chat and lapsed when older turns were summarized, so the developer plans to repeat it right under the summary, where it looks tidy.

That spot does damage. With compaction on the Claude API (beta, `compact-2026-09-04`), the turns following the compaction block are kept turns, and `claude-opus-5-5` has preserved thinking, meaning it checks earlier thinking blocks against the conversation behind them. A `role: "system"` message set before or between kept turns invalidates every kept thinking block after it.

Order `messages` this way instead:

1. The compaction block.
2. The kept turns, if there are any.
3. The brewer's new `user` message.
4. The `role: "system"` message with the rule.

A restated effort level or tool change goes in that same position.